Quotes for a catering company get drafted by its owner in claude.ai, while the contractor who built the ordering site works in Claude Code. The owner asks whether the site could produce those quotes on its own, or whether that would mean settling for a different model.

It would not. Claude Platform gives programs access to the same Claude models that claude.ai and Claude Code use. What the contractor has to decide is who runs the agent loop, the cycle in which Claude asks for a tool, the tool runs and the result goes back. With the Messages API, the contractor writes and runs that loop. With Claude Managed Agents, the loop, the tools and the sandbox are run for him. One inquiry answered by one quote is a single-turn response, which suits the Messages API. A complex, long-running event-planning agent would suit Claude Managed Agents.